An R&D vice president has approval to form a dedicated AI team. The easiest plan is to staff it entirely from one department and sort out ownership later, but she suspects the team would see only that department's needs.

Anthropic's Enterprise AI Transformation Guide for Life Sciences calls such a group a center of excellence: a specialized team dedicated to sustaining and expanding AI capability. On structure, the guide asks for two things. One is clear accountability. The other is cross-functional representation, meaning members drawn from different parts of the organization, and the guide's stated reason is that it prevents siloed thinking.

Applying this, the vice president settles who is accountable for what as she sets up the center, and she recruits from several functions instead of one.